**Q: My self-hosted Managed Agents worker waits for the session to go idle before running tools. Since enabling `async_tools`, it sometimes waits forever. What did I miss?**

With `async_tools` enabled, the session may never enter the idle state, so session status is the wrong trigger. Watch for `agent.tool_use` events instead.

Your original approach came from the usual lookup: the `tool_use_id` in a `user.tool_result` event is the id of the matching `agent.tool_use` event, and it can be found in `stop_reason.event_ids` on the last `session.status_idle` event. For async sessions, take the id from the `agent.tool_use` event itself. Run a call only if its `evaluated_permission` is `allow` or a `user.tool_confirmation` has allowed it. Note that `user.tool_result` (beta) is valid only on `self_hosted` environments.